# Glossary: terms in a Managed Agents webhook body

These entries define the parts of the JSON that Anthropic posts to a registered HTTPS endpoint when a Claude Managed Agents resource changes state. They refer to this example:

```json
{
  "type": "event",
  "id": "whe_9d5c1f7e...",
  "created_at": "2026-03-18T14:05:22Z",
  "data": {
    "type": "session.status_idled",
    "id": "session_01XYZ...",
    "session_id": "session_01XYZ...",
    "organization_id": "8a3d2f1e-...",
    "workspace_id": "c7b0e4d9-..."
  }
}
```

**Envelope.** The outer object. It holds `"type": "event"`, the event's `id`, `created_at`, and the nested `data` object.

**`created_at`.** A timestamp string at the top level of the envelope, not inside `data`. It gives the moment the event happened, which is separate from the moment a delivery was attempted.

**`data`.** The object that carries the details: the kind of event and the IDs of the resource, organization and workspace. For `session.status_idled` it has five fields, namely `type`, `id`, `session_id`, `organization_id` and `workspace_id`.

**`session.status_idled`.** An event kind that fires when an agent is awaiting input, or when the session has paused at its budget.

**Named resource ID.** A field whose name states which resource it identifies, such as `data.session_id`. Lookups should use this field, as in the Python SDK call `client.beta.sessions.retrieve(data.session_id)`.

**`data.id`.** A deprecated field. In the example it merely repeats the session ID, and handler code should not depend on it.

**Thin payload.** A body limited to the event type and resource IDs. The receiver fetches the resource to learn its current state.